**Q: I'm an admin and I'm happy to share my own Claude Code sessions with Anthropic. Can I join the Development Partner Program just for myself, without involving the rest of the team?**

No, enrollment doesn't work per person. The Development Partner Program, in which organizations voluntarily let Anthropic use their Claude Code sessions to improve its services and train models, is a setting that applies to all members of your organization. It also isn't silent: every member is informed that the organization has enrolled. If you join, your teammates' Claude Code input and output tokens from the first-party Claude API are covered along with yours. On prepaid billing, the person who joins should be an admin whom the organization has authorized to enter into agreements.